**Q: I'm about to publish my first skill for lawyers. I figure community skills get a lighter review than Anthropic's own Claude for Legal plugins, so is there anything I should run beforehand?**

The review isn't lighter. Community skills go through the same design review as the first-party Claude for Legal plugins, and it is available as a command in the `legal-builder-hub` plugin:

```
/legal-builder-hub:skills-qa
```

The Claude for Legal README (anthropics/claude-for-legal) advises anyone who builds for lawyers to run this QA against their own skill before publishing. It describes the check as "the review a lawyer would do if they could read code."